**My one-month report by tag works fine. Can I just stretch the dates and pile on more dimensions?**

Check first. Grouping a Usage and Cost Analytics API report by `tags.claude_apps` (for example `tags.claude_apps[cost_code]`, which counts projects, chats, and sessions) comes with limits, and they matter precisely when you change the date range or add another dimension such as `claude_project_id`. Review those limits before editing the request.

The considerations for a report by project tag also carry over: they apply to reports with chat and session tags as well. These reports are in beta for eligible Claude Enterprise organizations.